Permission to exec into the dispatcher pod, attach a debug container to it, modify a running pod, or create pods (directly or through an object that makes them) looks unrelated to credentials, yet in a Claude Managed Agents sandbox namespace on Kubernetes each one can expose a credential. So can access to Secrets, including write access, since editing `ANTHROPIC_BASE_URL` in the dispatcher's Secret redirects where the credential is sent. Keep the list of people and service accounts with these rights short. What they can reach is the environment key, which reads all of the environment's sessions and posts tool results.